**Q: So I added a skill to my Claude Code plugin, wrote the instructions in a README.md inside its folder, and nothing shows up. What am I missing?**

The file name is the likely cause. A skill's file must be named `SKILL.md`, not `README.md` or any other name.

That check is one of four that the plugin-structure skill, in Anthropic's plugin-dev plugin, gives for a component that isn't loading. If renaming doesn't fix it, go through the others. Verify that the file is in the correct directory and has the correct extension. Check the syntax of the YAML frontmatter, the metadata block at the top of the file, which applies to commands, agents and skills. Then confirm that the plugin is enabled in Claude Code settings.